**`claude_code_security_webhook_secret_updated`**

`claude_code_security_webhook_secret_updated` is an activity type in the Claude Compliance API feed, which is read with `GET /v1/compliance/activities`. It records that the HMAC signing secret for a Claude Code Security webhook was rotated. The required `webhook_id` string identifies the webhook whose secret changed, and the required `actor` field is present as well. An optional, nullable `scan_project_id` may accompany them.